**Q: Our `limited` Managed Agents sandbox uses a partner organization's Claude API key. Easiest fix seems to be swapping in a key from our own org. Any downside?**

Yes, and you should not make that swap. In Claude Managed Agents (beta), when sandbox code calls the Claude API with an API key or access token from the session's organization (the one that runs the session), the agent's tool settings, its approvals and its budget do not apply to those calls.

Move the call out of the sandbox instead. If the agent needs the result during the session, use a narrow custom tool that your application runs and whose input it checks. Calls that fit no other migration option belong on your own machine, CI or servers.